The bulk job is finished, yet the genealogy app's developer still has no text in hand. She submitted prompts asking Claude for short histories of surnames, watched the status reach `Ended`, and now needs the answers in her database.

In the Anthropic Rust SDK, the Message Batches API delivers output through a separate call. Once the batch has ended, `batches.results(&batch.id)` gives a value that is read one line at a time with `try_next`. Every line has two parts: `custom_id`, the label she gave the request, and `result`, its outcome.

```rust
let batches = client.messages().batches();
let mut results = batches.results(&batch.id).await?;
while let Some(line) = results.try_next().await? {
    let id = line.custom_id;
    match line.result {
        MessageBatchResult::Succeeded(result) => println!("[{id}] {:?}", result.message.stop_reason),
        other => eprintln!("[{id}] {}", other.kind()),
    }
}
```

The loop finishes when no lines remain. Lines arrive in any order, so she saves each one by `id`.